**Reaching protected MCP servers from hosted and self-hosted agents**

Agents in Claude Managed Agents often need MCP servers guarded by OAuth. On the Claude API, an agent gained the ability to authenticate as itself without a stored secret on December 8, 2026; access is requested through https://claude.com/form/workload-authorization-grants. Self-hosted deployments followed on December 9, 2026, letting your server obtain a separate OAuth access token per agent instead of using one you provide. Both are betas of the same agent identity feature, called workload authorization grants.